**Decision guide: recording a post-closing item in the integration-management tracker**

These questions help place an open item in the tracker kept by the integration-management skill, part of the corporate-legal plugin in Anthropic's claude-for-legal repository.

**Is it legal's workstream?** The skill presents itself as program management for what legal inherits once outside counsel has closed the deal: consents, contract assignments, entity rationalization, IP recordals and purchase agreement (PA) obligations. Running the business integration, IT systems or HR org design is not its job. For items in scope, it shows what is done, due, blocked or waiting on a decision.

**Is it a key PA date?** The Required Consents deadline, rep survival expiry and escrow release belong under `pa_dates`. Earn-out milestones go there as well, with measurement and payment dates and a fixed owner:

```yaml
      owner: "finance"   # always finance — legal tracks date only
```

**Is it a consent?** The tracker keeps `required_consents` apart from `desired_consents`. If the PA's Required Consents schedule names the consent, it is marked `required_consent: true` and gets a PA deadline. A consent without that marking has no PA deadline. Its status is one of `not_started`, `outreach_sent`, `in_negotiation`, `obtained`, `waived` or `refused`.

**Is it an action item?** Then it goes in the workplan, with these choices:

- Owner: `legal-owns` or `legal-supports`.
- Workstream: `legal`, `hr`, `it`, `finance`, `real-estate` or `other`.
- Priority: `critical`, `high`, `medium` or `low`.
- Deadline basis: `pa-obligation`, `regulatory` or `best-practice`.
- Status: `not_started`, `in_progress`, `complete`, `blocked` or `deferred`.

**Is something holding it up?** The obstacle is described in `blocker`, and the id of an item it waits on goes in `depends_on`.